An agent that needs to recall a founder's preferences, earlier decisions or the items it has already handled is given a single memory store in `read_write` mode. That store is attached to each session or deployment and starts out with 2–3 memories added at launch. Agents whose runs stand alone skip memory entirely, which is simpler. Anthropic's launch-your-agent skill makes this choice for Claude Managed Agents at question 7 of its founder interview, the question on learning.